**Q: So our async Python worker fans out a heavy load of simultaneous calls to the Claude API. Does Anthropic's SDK offer anything aimed at performance for that?**

It offers the aiohttp backend, meant for high-concurrency async workloads. `AsyncAnthropic` uses httpx2 by default, and switching takes an install plus one constructor argument.

First add the extra:

```bash
pip install "anthropic[aiohttp]"
```

Then import `DefaultAioHttpClient` and hand an instance to the async client through `http_client`:

```python
from anthropic import AsyncAnthropic, DefaultAioHttpClient

async def main():
    async with AsyncAnthropic(http_client=DefaultAioHttpClient()) as client:
        ...
```

Both steps are needed. The install makes the backend available to the Anthropic Python SDK, and the `http_client=DefaultAioHttpClient()` argument selects it in place of the default httpx2 backend.